**No IDE today, editing over SSH:** I can't auto-import. What are the fully qualified names I need for configuring OpenTelemetry tracing on the Anthropic Java SDK?

**Answer:** There are four:

```java
import com.anthropic.core.RequestOptions;
import com.anthropic.core.opentelemetry.OpenTelemetryContentMode;
import com.anthropic.core.opentelemetry.OpenTelemetryOptions;
import com.anthropic.core.opentelemetry.OpenTelemetryRequestOptions;
```

Each has its own job. `OpenTelemetryOptions` holds a client's tracing configuration and goes into the client builder's `.openTelemetry(...)`. `OpenTelemetryContentMode` supplies values such as `CONTENT` for the content mode in the nested `traces` options. `OpenTelemetryRequestOptions` carries per-call tracing data, namely the conversation ID, and it is placed inside `RequestOptions` for that call. Watch the packages while typing: `RequestOptions` lives directly in `com.anthropic.core`, and the other three are in `com.anthropic.core.opentelemetry`.